**Q: I'm new to Claude plugins and poking around the iubenda one. Setting aside the tools that make or remove things, which ones deal with scanning, listing and updating?**

The iubenda plugin for Claude, which handles privacy policies and cookie banners for websites, names its tools with a verb at the front, so these groups are easy to pick out.

Two tools concern scans: `start_scan` and `get_scan`. Three are listing tools: `list_sites`, `list_pcp_services` and `list_site_pcp_services`. The update tool is `update_cookie_solution`.

For context on the scan pair, the plugin offers a cookie scanner that finds the trackers and third-party services on a live site, and you can then add what it finds to your policy.